To be able to ask, weeks from now, whether today's Access Transparency entries are all still present, unmodified and in their original order, a Claude Platform customer has to save something today. The thing to save is a checkpoint. Anthropic issues one each time the organization's beta transparency log gets larger, as a short piece of text that one or more of the log's signing keys have signed. Holding it entitles the customer to demand that proof against the current log.